A home-made build script at a board-game publisher stamps the company's root certificate into any container that passes through it. The developer plans to send both containers of the Claude connection to the rules database through that script, since it has never caused trouble.

For an MCP tunnel in Claude Enterprise, that habit carries a cost. Once an image trusts the certificate authority (CA) of a forward proxy that intercepts TLS, the forward proxy can read tokens. A setup token's holder can add or revoke a CA on the tunnel, and a holder of both the setup token and the connect token can impersonate the stack's proxy.

He should first make the inspection choice: exempt the tunnel client, or inspect all connections. Then he adds the CA only to the images that the choice requires, `tunnel-gateway`, `tunnel-client` or both, and leaves any other image as published.